**Our C# service never sets `Effort`. If all we change is the model, from Claude Opus 5 to Claude Opus 5.5, is the request equivalent?**

No, it will run one effort level lower. Effort determines how many tokens Claude spends on a response, and a Messages API request that omits it gets the model's default. Claude Opus 5 and earlier Opus models default to `high`, while Claude Opus 5.5 defaults to `medium`. This holds in every SDK; the field is `Effort` in C# and Go and `effort` elsewhere.

Don't pin `high` just to match the old behavior. The recommended start on Claude Opus 5.5 is `medium`. From there, try several of its five levels (`low`, `medium`, `high`, `xhigh`, `max`) on your own tasks instead of carrying over an earlier model's setting.